Noor leads a documentation team and wants an automated check on submitted pages. Writers need to see the verdict at once, know where each problem sits, and not be flagged for things that are fine.

The validation agent template in `system-prompt-design.md`, from Anthropic's plugin-dev toolkit for Claude Code plugins, sets four quality standards that fit: all violations include specific locations, severity is clearly indicated, fix suggestions are provided, and there are no false positives. Its output format puts the verdict first:

```markdown
## Validation Result: [PASS/FAIL]

## Summary
[Overall assessment]

## Violations Found: [count]
### Critical ([count])
- [Location]: [Issue] - [Fix]

### Warnings ([count])
- [Location]: [Issue] - [Fix]

## Recommendations
[How to fix violations]
```

Violations are counted and divided into Critical and Warnings, and each entry carries a location, the issue and a fix. Noor places the standards and this format in her agent's system prompt.